Grace is writing the handlers for a Model Context Protocol (MCP) server that runs nightly inventory jobs. Her stop and answer handlers acknowledge everything, even IDs the server has never issued, so a client with a typo notices the mistake only on later status checks.

The MCP Tasks Extension (SEP-2663, created 2026-04-27) makes `tasks/update` and `tasks/cancel` ack-only, meaning a success returns an acknowledgment without task state. That design avoids synchronous reads of task state on the success path. It is not meant to hide errors that the server can detect at request time. Servers SHOULD still return errors for clearly invalid requests such as an unknown `taskId`; for an invalid or nonexistent one, the JSON-RPC code is `-32602` (Invalid params).

Grace adds that check, giving clients a faster signal than `tasks/get` polls would. The SEP is Final and historical, so she also consults the current specification.